Subskill 1 (Intake & Assessment) of the prior-auth-review-skill, found in Anthropic's anthropics/healthcare repository, writes its consolidated output to `waypoints/assessment.json`. The skill estimates that this stage of a prior authorization review takes 3-4 minutes. Afterward the user sees this prompt:

```
Ready to proceed to Subskill 2? (Y/N): ___
```

A Y continues to Subskill 2 (Decision & Notification). An N makes the skill save and exit.